A research editor once caught a tidied-up CEO remark in a draft and now wants every quotation traceable to who said it and where. The S&P Global plugin's `earnings-preview-single` skill (anthropics/financial-services) addresses this in Phase 2. It tells Claude to write `/tmp/earnings-preview/transcript-extracts.txt` while the earnings transcript is still in context, without waiting. The file opens like this:

```
TRANSCRIPT_SOURCE: [Call Name, e.g., "Q3 2025 Earnings Call"]
KEY_DEV_ID: [key_dev_id]
CALL_DATE: [date]
FISCAL_QUARTER: [Q# FY####]

=== VERBATIM QUOTES (copy-paste exactly — do NOT paraphrase) ===
QUOTE_1: "[exact text from transcript]"
SPEAKER_1: [Name], [Title]
CONTEXT_1: [1 sentence on where this appeared — prepared remarks or Q&A]
```

Here `key_dev_id` identifies the earnings call. The template has four quote slots, `QUOTE_1` through `QUOTE_4`. Each one is copy-pasted, never paraphrased, and comes with the speaker's name and title and a context note.